Offensive capability is accelerating, in Anthropic's view, and that means the cycle of finding a vulnerability and fixing it has to close more quickly. This is the rationale Anthropic states on its cybersecurity solutions page for handling source-code security as a single unbroken loop. The loop is run by Claude, which the page says works through threat modeling, discovery, verification, triage, and patching on a codebase while carrying context across all of those stages.